**Surely a federation rule with `org:admin` is a superset, so our pipeline can create agents with it too?**

It isn't a superset. With the Anthropic Terraform provider on the Claude API, a federation profile manages Claude Managed Agents resources, such as agents, vaults and environments, only through a rule with the `workspace:developer` scope. No other scope works for them. A rule with `org:admin` is what you need for organization resources such as workspaces, workspace members, service accounts and federation rules.

How the token arrives decides how it's classified. One that comes from the federation environment variables counts as a federation profile and follows the rules above. One placed in `ANTHROPIC_AUTH_TOKEN` or in the provider block's `auth_token` argument counts as whichever credential it came from.